**Q: Rolling Claude Code out company-wide via Claude Console, somewhere between 80 and 600 engineers depending on adoption. Per-head rate limit guidance?**

Your range crosses three recommended bands for API organizations. At 50-100 users, budget 25k-35k tokens per minute (TPM) and 0.62-0.87 requests per minute (RPM) per user. Between 100 and 500 users, the recommendation is 15k-20k TPM and 0.37-0.47 RPM each. Once you reach 500+ users, it becomes 10k-15k TPM and 0.25-0.35 RPM per user. An 80-person start therefore uses the first set, and a 600-person rollout uses the last. The limits apply to the organization as a whole, so these per-user figures are for calculating the shared total.